# Setting up your first project in Claude

Any Claude user can make projects, and a paid subscription is not needed to start. Free accounts are limited to five projects, so on a free account it makes sense to give each project a distinct purpose, such as one course or one hobby.

**1. Open the Projects page.** Hover over the left side of your account and click "Projects." You can also type claude.ai/projects into your browser.

**2. Start a new project.** The "+ New Project" button is in the upper right corner.

**3. Name and describe it.** Claude cannot see either field. A description reading "Help me revise organic chemistry" tells Claude nothing, so anything Claude should know belongs in steps 4 and 5.

**4. Upload reference material.** The project knowledge base, the store of content Claude draws on for this project, sits on the right side of the project's main page. Click "+" and add documents, text files or code snippets. Claude processes them and uses them as context in every chat in the project.

**5. Write project instructions.** Click "Set project instructions," describe how Claude should behave and respond, and click "Save instructions." A chemistry student might write: "Quiz me one question at a time and explain each wrong answer." These instructions apply to all chats in the project.

**6. Chat.** With the project set up, start a chat inside it. Each chat you open there has the same uploaded material and the same instructions.